**Q: The bracketed tags in my launch reviews add clutter. Can I use the customize command in Anthropic's product-legal plugin to switch them off, and maybe loosen the claim substantiation rule too?**

The `/product-legal:customize` skill in claude-for-legal tells Claude to flag requests like these as guardrail degradation, meaning a change that weakens the plugin's built-in safeguards. It names three markers as "load-bearing" and says not to remove them: the `[review]` flag, source attribution tags, and `[verify]` tags on cited regulations. On substantiation, the skill states that the requirement on claims is the thing `/marketing-claims-review` exists for, and that weakening it defeats that skill. Claude's instructions are to leave the tags in place and raise the concern.